A developer who just moved from a regional bakery chain, where Claude was purely a staff tool, to a vendor of Claude-powered utility billing assistants is asked to add safeguards for employee prompts. She is tempted to repeat what worked at her last job.

The right path for Enterprise Frontier Safeguards (EFS, in beta) depends on who uses Claude and where:

- **The company offers EFS to its customers:** create or link an internal organization, a separate one for staff use of Claude.
- **The company doesn't serve Claude to customers:** follow the standard EFS setup on Claude Platform. The bakery chain fits here.
- **Customers' traffic runs on another platform:** start by checking EFS availability.

Her new employer offers EFS to utilities on Claude Platform, so the first path applies. Had that traffic run on another platform, checking availability would come first.